The owner of a small bakery chain built a tool that sends quarterly figures to Claude through the Messages API with the request "analyze this". The replies read like generic summaries, and she wants something she can act on. Giving Claude a role through the system prompt fits this need. In the Messages API, the system prompt is set with the dedicated `system` parameter of the request.

According to the evaluation answers in the Claude Cookbook guide "Retrieval augmented generation" (July 2, 2024, recorded with Claude 3 Haiku generating and Claude 3.5 Sonnet judging), a role such as CFO for financial analysis produces more detailed, insightful, structured and actionable analysis than no specific role. She could set `system` to a line such as "You are the CFO of a regional bakery chain" and send the figures as the message. The finding comes from that Claude 3-era material.